The beta tool runner in the Anthropic TypeScript SDK normally waits for your loop body to finish with a reply before running that reply's tools. Tools can instead start during streaming, the moment each call is fully written, when you set `stream: true` and `runToolsEagerly: true` on `toolRunner()`. The risk is duplicate work. Cutting the reply short or replacing the history does not stop a started tool, and its result never reaches the model in use, such as `claude-sonnet-5-6`, which may request that call again. Any call that is unsafe to repeat should be held with `runner.deferToolCall()`.